**Q: What's eating my context in Claude Code? I haven't typed that much.**

Your messages are only part of it. Claude's context window in Claude Code holds:

- the conversation history
- file contents
- command outputs
- CLAUDE.md, your file of persistent project instructions
- auto memory, the learnings Claude saves automatically
- loaded skills
- system instructions

The window fills up as you work, including when Claude reads files and runs commands. To see what is using the space, run:

```
/context
```

Claude compacts the conversation automatically as context fills, but instructions from early in the conversation can get lost, so keep persistent rules in CLAUDE.md.